**Changing keyboard shortcuts in Claude Code**

Users who wanted their own keyboard shortcuts in Claude Code got them on January 23, 2026, in version 2.1.18. That release made shortcuts customizable in two notable ways: bindings could be configured separately for each context, and chord sequences could be created. The starting point for setting any of this up was the slash command `/keybindings`.